**Q: Our LLM gateway's content filter scans only the newest message. Once we block one with `dlp_request_denied`, Claude Desktop on 3P drops it, so that's enough, isn't it?**

No. When your gateway answers `400` with `dlp_request_denied` in `error.details.error_code`, the session doesn't send the refused request again, but the refused message stays in the conversation. Each later request carries it too, so a filter that reads only the newest message would miss it from then on.

The message keeps traveling until the user edits it in the Claude tab, selects **Rewind** in Code, or starts a new task or session. Have your gateway check the whole conversation in each request.